`cache_control: { type: "ephemeral" }` is written as a field of the request object itself when you use automatic prompt caching on the Claude API. Prompt caching makes repeated context cheaper on later requests. In the TypeScript SDK, the field is a sibling of `model`, `max_tokens`, `system` and `messages` in the argument to `client.messages.create`.

```typescript
const response = await client.messages.create({
  model: "claude-opus-5-6",
  max_tokens: 16000,
  cache_control: { type: "ephemeral" }, // top level of the request
  system: largeDocumentText,
  messages: [{ role: "user", content: "List the main topics" }],
});
```